**Rome2Rio in the Claude marketplace**

Rome2Rio is a travel-planning plugin listed in the Claude marketplace on claude.com. It appears under the tagline "Discover how to get anywhere", and its listing says that it helps users figure out how to get anywhere in the world. The listing carries an "Add to Claude" button, which is how a user adds the plugin.

*Scope of trips.* According to the listing, a user can ask about any trip. The range it gives runs "from local routes to global journeys", so short trips and long ones both fall within the stated scope.

*Transport modes.* A transport mode is a way of travelling, and the listing names five of them:

- train
- bus
- ferry
- car
- flight

Combinations of these modes are covered as well. The listing says that the ways to get to a destination appear instantly and "all in one place", and that a map makes it easy to view and compare the travel options.

*Tools.* The listing has a Tools heading with two entries beneath it, `get-routes` and `get-schedules`. Both names are written in lowercase with a hyphen, and both begin with `get-`. These two are the only tools that the Rome2Rio listing names.